Email notifications supplement the `external_key.*` and `external_storage.*` events of Claude Platform organization webhooks (beta). When a customer-managed encryption key or a customer-owned storage bucket fails or recovers, Anthropic usually also emails the organization members who can manage encryption keys, such as those with the `admin` role. An organization doesn't need a key to get the bucket emails. The email about a key failure names workspaces that your key management service (KMS) recently refused, but it might not list all of them.